# From Error Code to Identifier: Naming Patterns in the Claude API SDKs

An *error code* is a specific label on some Claude API errors. Every code has a class or constant in the SDKs, named after the code itself. The monthly spend cap code, `enforced_spend_limit_reached`, shows three patterns across eight languages.

**Pattern 1: the name followed by `Error`**

- Python: `anthropic.EnforcedSpendLimitReachedError`
- TypeScript: `Anthropic.EnforcedSpendLimitReachedError`
- Ruby: `Anthropic::EnforcedSpendLimitReachedError`

**Pattern 2: the name followed by `Exception`**

- Java: `com.anthropic.models.EnforcedSpendLimitReachedException`
- PHP: `Anthropic\EnforcedSpendLimitReachedException`
- C#: `Anthropic.Models.AnthropicEnforcedSpendLimitReachedException`

The C# class also has `Anthropic` at the front of its own name, which is easy to drop when translating from another language.

**Pattern 3: `ErrorCode` in front of the name**

- Go: `anthropic.ErrorCodeEnforcedSpendLimitReached`
- Rust: `ErrorCode::EnforcedSpendLimitReached`

The third pattern has a second use in streaming. When the API sends an error event, meaning an error reported after a stream has started, Go code compares the result of `ErrorCode()` with the Go identifier, and Rust code compares the result of `error_code()` with the Rust one.

**Where the pattern stops being reliable.** The name follows from the code, but the location doesn't. The namespaces listed above are those of this particular class, and the class for a different code might sit somewhere else. A Java developer shouldn't assume `com.anthropic.models`, and a C# developer shouldn't assume `Anthropic.Models`. Searching the SDK's source for the class name reveals the right namespace.